**From Prompt to Production: Testing a Claude Ticket Router**

Ticket routing with Claude means sending a customer support ticket to the Claude API and having the model assign it an intent, a category such as `Order Tracking` or `Refund/Exchange` that can decide who handles it. Reading a classification prompt tells you little about how well it will perform. Its quality is hard to judge until it is deployed in a test production setting and run through evaluations, and prompts often go through testing and optimization before they are ready for live traffic.

Deployment begins with a wrapper function around the API call. In Python it can be `classify_support_request(ticket_contents)`, which accepts the ticket text as a string and hands back two values: a one-sentence summary of the request and the intent label. The same function would be `classifySupportRequest()` in TypeScript, Go, Java and PHP, and `ClassifySupportRequest()` in C#. A team that already runs an automation built on traditional ML should match that automation's signature instead of adopting this one.

With the wrapper in place, readiness becomes a measurement. Run the classifier over a set of test cases and compare the results against the success criteria and thresholds the team set earlier. A solution is judged by how it performs against those numbers.

Two metrics make a reasonable starting pair. Accuracy captures how often the predicted intent matches the known correct one. Cost per classification captures what each ticket costs to process. These two are an example set rather than a complete one, and a team may need to assess Claude along other axes depending on what matters to it.